**`Read(*)` and its startup warning in Claude Code**

`Read(*)` is a Claude Code permission rule for the `Read` tool with a wildcard as its specifier, the part in parentheses. Claude Code may show a startup warning stating that the rule `adds nothing to Read's default`. When that warning appears, the `Read(*)` rule can be deleted from the settings file that contains it.